Every time Sofia scans her team's internal scheduling tool, she retypes the same background: who the users are, which parts face the internet, what is trusted. She would prefer one reusable document, but has never written such a thing.

The Claude Security plugin for Claude Code can draft it. A threat model here is a file that you can give to later scans. Sofia starts Claude Code at the root of her repository and enters:

```text
/claude-security:threat-model
```

Claude first reads her code and any scan report. It then asks about her system and about what else it may read: folders, her connectors, or text that she pastes. If she allows connectors, Claude's search terms leave her machine, and Claude can be misled by what it reads there or by pasted text. She should check the draft before saving it, because a wrong statement can hide a vulnerability from a later scan.